On Monday morning, a supervisor has five investigators and must decide which providers they look at first. After a run of the fraud-detection skill in Anthropic's Claude for Healthcare plugin, she opens the directory that the run wrote:

```
~/.claude/data/healthcare/fraud-detection/out/run-<timestamp>/
```

Inside is `index.html`, a ranked dashboard of every flagged provider. It shows exposure dollars, scheme mix, finding count and top adjudication outcomes. The dashboard is sortable and links into the per-provider referral packets, so she can move from a ranked row to the detail behind it.

The same directory holds three stage snapshots: `referrals.json`, `adjudicated.json` and `synthesized.json`. Together they form a full audit trail, which the supervisor can consult when someone asks how a finding fared as it passed through the pipeline.